Project sharing on Claude Team and Enterprise plans gives colleagues the same Project setup. For a legal team, that means everyone reviews contracts against identical standards, and nobody has to configure a personal approach. When the standards change, one update to the Project's knowledge base propagates the change to all users of that Project.